**Links at or inside `.mcpb-cache`**

A plugin listed in a Claude Code marketplace must not ship a link at a `.mcpb-cache` folder or anywhere within one. `claude plugin validate` treats such a link as an Error on the entry's `plugins[i].source` field in `marketplace.json` and explains the danger:

```text
<path> is a link. Claude Code may unpack the plugin's MCP bundles through it and write outside the plugin. Delete it.
```

Removing the link named in `<path>` is the fix.